**Q: My converter produced a valid JSON schema with all the right types for my tool function. I figure the types are what matter, so I'm done, correct? This is for Claude on Amazon Bedrock.**

A: You still have the most important step ahead of you: adding a detailed description to each property. Go through the generated schema and give every property a `description` key. For a function such as `process_data(ids, profile, primary_id, value)`, the schema may already say that `ids` is an array of numbers and that `primary_id` is a string, and each of those properties should also gain its own `description`. These descriptions help Claude understand exactly what each argument does and how to use it, so make them very detailed.